**Q: What is the Learning Style Plugin for Claude Code, and where does it live?**

The Learning Style Plugin is the plugin in the `plugins/learning-output-style` folder of Anthropic's `claude-plugins-official` GitHub repository, which holds Anthropic's own plugins and the marketplace of that name for Claude Code. It joins two things: the Learning output style, which was never shipped, and explanatory functionality that adds educational insights about implementation choices. Both are delivered as a SessionStart hook, meaning the plugin adds its instructions at the start of each session. Those instructions encourage Claude to ask you for code at decision points and to explain the choices made along the way.